**`check_jti` on a federation issuer**

`check_jti` is a boolean setting on a Claude API federation issuer, a registered external OIDC identity provider. It controls whether the jwt-bearer exchange enforces JTI single-use, a form of replay protection, for tokens from that issuer. The setting applies only to assertions that carry a `jti` claim. Tokens without one are accepted with no single-use enforcement. It can be set through the beta Update Federation Issuer endpoint with a body such as:

```json
{"check_jti": true}
```